An `ask` event in Claude Managed Agents is a tool call that has paused for the client's allow or deny decision; the Go SDK marks it with `EvaluatedPermission` equal to `anthropic.BetaManagedAgentsAgentEvaluatedPermissionAsk`. Reconnecting does not remove the duty to answer these calls. The client answers paused calls on the live stream, and it also answers any `ask` in the history from `client.Beta.Sessions.Events.ListAutoPaging` that has neither a confirmation nor a result.